**Pointing Claude at a server's tools from a prompt**

A Model Context Protocol (MCP) server that offers both tools and prompts can connect the two by naming a tool in the prompt's text. Consider a document server whose goal is to have a document rewritten in markdown. Given a document ID, the instructions ask Claude to add headers, bullet points and tables as necessary, and they include the line "Use the 'edit_document' tool to edit the document." Claude Academy's Python example of this approach is the prompt named `format`.